Which credential should the reporting job use? The question comes from a developer at a community theater ticketing tool who has just switched on the Compliance API and wants to list the times Anthropic staff viewed the tool's prompts. Those views are Access Transparency events, delivered to eligible customers as `anthropic_access` activities on the Compliance API Activity Feed. Two kinds of key can read them once the Compliance API is on: a Compliance Access Key or an Admin API key. Timing matters for the second kind. An Admin API key that was created before the Compliance API was turned on can't read the feed. If the team's password manager holds an older Admin API key, the developer leaves it alone, creates a new one now that the Compliance API is active, and gives the fresh key to the job.